A sync that halts near 1,000 files suggests a Claude Code version older than v2.1.334, and updating is the remedy. The ceiling for a Design System artifact published by `/design-sync` is 256 MiB overall and 4,080 files. Each component accounts for as many as two, and the first sync following a move from standalone Claude Design adds the moved files. If the repository is too big, name components for Claude to leave out, then commit the resulting edit to `.design-sync/config.json`.